`Create<T>()` on `client.Messages` takes your schema as its type argument in the Claude C# SDK. Supply any plain class or record as `T` to use structured outputs, which make Claude respond with JSON that follows a schema. From `T` the SDK derives a JSON schema and transforms it, and every text block in the response is parsed back into `T`.

```csharp
var client = new AnthropicClient();

var response = await client.Messages.Create<Ticket>(new MessageCreateParams
{
    Model = Model.ClaudeOpus5_6,
    MaxTokens = 1024,
    Messages = [new UserMessageParam { Content = "Summarize: checkout is down for everyone." }],
});

public record Ticket
{
    public string Summary { get; set; } = "";
    public bool Urgent { get; set; }
}
```